**Q: One customer opens our Zoom Meeting SDK Web app through an enterprise proxy, and we just can't get the page cross-origin isolated. So I guess we have to treat the whole app as unsupported for them?**

That goes further than the guidance asks. The Meeting SDK Web reference in the partner-built Zoom plugin for Claude covers this case: when the environment cannot be isolated, for example because of an enterprise proxy or incompatible embeds, treat gallery view and HD features as best-effort and fall back gracefully. The best-effort status applies to those features. This is the reference's third step, after serving the required COOP/COEP headers so that `crossOriginIsolated` can become true and avoiding embedding contexts that break isolation.